# Design note: a table view of an environment's work items

**Goal.** An internal page shows the work items in one environment, a row for each. Its data comes from List Work Items, a beta endpoint of the Claude API, called as `GET /v1/environments/{environment_id}/work` with the environment's ID as a string in the path. On `api.anthropic.com` the backend authenticates with the environment key, since the endpoint rejects a Claude API key.

**Response handling.** The body is a `BetaSelfHostedWorkListResponse`. Rows are built from its `data` array of `BetaSelfHostedWork` items. Its other member, `next_page`, drives a "More" button. A string value is kept and sent as the `page` query parameter on the following call. A null value leaves nothing to send, so the button is hidden.

**Fields available.** Anthropic's example response shows these fields on a work item:

- Names ending in `_at`: `created_at`, `acknowledged_at`, `started_at`, `latest_heartbeat_at`, `stop_requested_at` and `stopped_at`.
- Identifiers: `id` and `environment_id`.
- Nested objects: `data` and `metadata`.
- The rest: `state`, `type` and `secret`.

**Column choices.** The table shows `id`, `state` and `created_at`, plus the `id` and `type` found inside each item's `data` object. For the example item, `state` would display `queued` and the nested type would display `session`. The item-level `type` in that example is `work`, so the parser must not confuse it with the nested one. The example's `metadata` is `{"foo": "string"}`, an object with a string value, and it goes in a detail panel.

**Page size.** The design leaves `limit` unset, which caps each call at the default of 20 items.